Two tools misbehave inside a photo-backup agent's sandbox on Claude Managed Agents. A tagging CLI quits on launch with no network traffic. A storage client does send requests, but the service refuses them all. Both keys work on the developer's laptop.

The cause is shared. With an `environment_variable` vault credential, the real secret is substituted at egress, after a request has left the sandbox, so local code has only an opaque placeholder. A CLI that validates key format, for example checking that it starts with `sk-`, sees the placeholder and may fail at startup. A client that computes a request signature from the secret, such as AWS SigV4, signs with the placeholder and is rejected.

When vault credentials don't fit, register a custom tool: the agent emits an allowed `agent.custom_tool_use` event, your application makes the call with the key it holds, and it returns `user.custom_tool_result`.